**Model, platform, API: which variable decides whether Claude can cite?**

A request to Claude involves three independent choices: the model that answers, the platform that serves it, and the API that receives the call. For citations, the Claude Platform feature that returns the document passages behind each claim in an answer, only one of these choices separates supported setups from unsupported ones.

The model is not that choice. Citations are available on every model, and the Messages API entry for the feature covers all models with none left out. A developer weighing `claude-haiku-5-5` against `claude-opus-5-6` can disregard citation availability, since both have it.

Among the seven listed platforms, the platform does not decide the matter either. Anthropic's first-party Claude API offers citations in the Messages API, and so do six other routes:

- Amazon Bedrock
- Amazon Bedrock (bedrock-runtime)
- Claude Platform on AWS
- Claude Models on Google Cloud (Anthropic managed)
- Claude Models on Google Cloud (Google managed)
- Microsoft Foundry

That leaves the API. In the Messages API the status of citations is Available. In Managed Agents it is Not available, and selecting a different model does not alter that. The useful question at design time is therefore which API will receive the document, rather than which model will read it.

Data handling status points at the same API. Citations are listed as Eligible for HIPAA readiness, and the endpoint to which this applies is `/v1/messages`. The feature is also eligible for zero data retention at that endpoint, with restrictions that apply to Covered Models.